# Case study: reusing someone else's agent definition with `ant`

A developer receives a YAML file, `agent.yaml`, that defines an agent, and wants to create it with `ant`, the Claude API's CLI. Agents are in beta and use the `ant beta:agents` commands.

```yaml
name: Research Agent
model: claude-opus-5-6
system: "@./prompts/researcher.txt"
tools:
  - type: agent_toolset_20260401
```

**First, she searches for `@`.** A quoted path with an `@` prefix is a file reference: in a stdin document or a structured flag value, `ant` loads that file into a string or binary field. A document can name any file that her account can read, and the contents go out in the request. The file therefore needs the level of trust she gives her own command line. References differ from file-path flags, which take a bare path, as in `ant files upload --file ./report.pdf`.

**Next, she reads every field.** `ant` forwards the whole document, including nested fields that match no flag, so `--help` output doesn't limit what is sent.

**Then she renames the agent without editing the file.** Flags and stdin are merged, with flags taking precedence:

```bash
ant beta:agents create --name "Researcher" < agent.yaml
```

The name comes from the flag, the model and tools come from the YAML, and the system prompt comes from the referenced text file.

**The alternative** is to type the definition herself, with the prompt inline and no flags or references at all:

```bash
ant beta:agents create <<'YAML'
name: Research Agent
model: claude-opus-5-6
system: |
  You are a research assistant. Cite sources for every claim.
tools:
  - type: agent_toolset_20260401
YAML
```